**Asking Claude aloud about email, calendar, or the web**

A user who has connected Gmail, Google Calendar, Google Docs, or Slack to Claude can ask about them by speaking, for example to check the calendar before a meeting. Claude can also run a web search during the same spoken exchange. Both abilities are part of voice mode in the Claude apps. Free users can connect one tool and paid users more. Expect a short delay when several tools run together, and note that not every result appears on screen.